"Testing PKCE Implementation" is the part of the Zoom plugin's PKCE guide that lists three tests for an implementation of PKCE (Proof Key for Code Exchange). The first verifies the format of the code_verifier and the code_challenge. The second verifies the SHA256 hashing against a known verifier and challenge pair. The third tests the token exchange by sending a curl request to `https://zoom.us/oauth/token`. The guide belongs to the OAuth skill of the Zoom plugin, a partner-built plugin in Anthropic's knowledge-work-plugins GitHub repository.